A developer running a patent-landscape research tool turned the model's effort down to speed it up. Reports now come back quickly, but customers say that they miss important findings.

A middle option exists on the Claude API: return to `medium` effort and show the model elapsed time. That means ending the task with the "Time matters here" sentence and adding a clock such as `[elapsed 252s]` before every request.

Anthropic compared the two setups with a single Claude Opus 5.5 agent. At `medium` with the sentence and clock, it scored higher than at `low` by 9.2 points on the DRACO deep research benchmark, 2.5 on Humanity's Last Exam, and 11.0 on an internal physics set. The price was speed: the typical task took 1.2 to 3.2 times as long as at `low`. The clock is the gentler tradeoff, recovering quality and giving back some time.